Before filing an access request with her infrastructure group, the developer of a fitness-class description writer wants to list exactly what she needs in AWS to let Claude use a company-owned key. She also remembers that the group limits key access by network address.

Two items belong on the request for customer-managed encryption keys (CMEK) with AWS KMS. The first is permission to create KMS keys and to set their key policies, which means these two IAM actions:

```text
kms:CreateKey
kms:PutKeyPolicy
```

One lets her make the key, and the other lets her set the policy that gives Anthropic's IAM role access to it. The second item concerns the network rule. Wherever an IP restriction applies to AWS KMS access, it has to allow Anthropic's outbound IP addresses, so the group needs to include them in that restriction.